**`1,200` against `1200`**

The expected value in an eval row is `1200`, and the Claude application writes `1,200`. A literal string comparison rejects it, as it may also reject correct replies that add a unit, change case or spacing, sit inside markdown fences, arrive within a full sentence, or give `4.0` for `4`. The fix is to put the output and the expected answer alike through normalisation, or to allow a short list of equivalent forms. An exact-match or substring grader treated this way meets the "not overly rigid" check.